**Can a server-held conversation be fetched or removed by a call?**

No such call exists. A developer can't enumerate these conversations, retrieve one, or delete one through the API. Sending only the new messages each turn doesn't alter the bill or the rate limits either, since both work as they do otherwise. The beta feature in question is message threads, set with the `thread` parameter and offered on Claude in Microsoft Foundry, Claude Models on Google Cloud (Anthropic managed), Claude Platform on AWS, and the Claude API.